Claude Platform's Pricing page (platform.claude.com/docs/en/about-claude/pricing) is the full price list for Claude models, and it includes Batch API discounts and prompt caching rates. Claude Fable 5 shows what such figures look like for one model, in dollars per million tokens (MTok): Batch API requests get 50% off input and output, a 5m cache write costs $12.50 / MTok, a 1h cache write costs $20 / MTok, and a cache read costs $1 / MTok. Cache read prices differ from model to model, so Claude Fable 5's figure should not be carried over to another model.